**`already_member` (Claude API Invites error)**

`already_member` is an error code of the Claude API's organization Invites resource, returned with HTTP status 400. It means that the email address already belongs to a user in the organization. The error message names that user, so the existing member can be identified from the message itself.

```
error_code: "already_member"
```